Keeping the prompt cache intact while raising or lowering Claude's token spending in the middle of a conversation is possible on Claude Opus 5.6, Claude Fable 5.2 and Claude Mythos 5.2, provided the platform in use supports it. A conversation might, for example, start at `medium` and switch to `high` for a harder step. The mechanism is an `output_config` supplied per message, and the feature is called per-message effort.